The anthropics/skills repository lists three skill-set directories in its README. `./skills` holds skill examples in four categories: Creative & Design, Development & Technical, Enterprise & Communication, and Document Skills. `./spec` holds the Agent Skills specification. `./template` holds a skill template. A skill, in Anthropic's usage, is a folder of instructions, scripts and resources that Claude loads dynamically.